**Fetching call records for a whole Zoom Phone account**

Two endpoints return call records for an entire Zoom Phone account. A GET to `/phone/call_history` returns the account's call history under the operation ID `accountCallHistory`, while a GET to `/phone/call_logs` returns its call logs under `accountCallLogs`. Call history has no tag of its own in the Zoom plugin's Phone reference in Anthropic's knowledge-work-plugins repository: both endpoints belong to the 15 operations of the Call Logs tag.